Machinists at a fabrication shop ask an agent for cutting speeds and thread dimensions many times a day. A bad number ruins material, so the developer sketches three safeguards: a graded goal on every reply, a second agent to verify, and client code that resubmits doubtful answers.

On Claude Managed Agents (beta), none of the three is recommended for this kind of agent. Q&A, support and solver agents that answer a stream of requests take plain `user.message` events. They get no outcome (the rubric-graded loop started by `user.define_outcome`) per answer, no checker agents and no client re-check loop, however much accuracy matters.

The line falls at deliverables. A request that becomes its own deliverable, such as a PR per issue, still gets an outcome in its session. A reply or a short answer, like a single feed rate, does not.